`trigger_context.type: "manual"` marks a deployment run in Claude Managed Agents (beta) that was requested on demand, whereas a cron-fired run shows `"schedule"`. Such a record is written by `POST /v1/deployments/{deployment_id}/run`, which creates a session immediately. The intended use is testing a deployment before committing to its schedule, and a paused deployment accepts the call as well. No `deployment_run.*` webhook event is emitted for it. The Python SDK equivalent:

```python
client.beta.deployments.run(deployment.id)
```